**Q: Self-hosted worker for Claude Managed Agents on AWS. No Anthropic key is exposed to the agent. Are confirmations safe from scripts?**

Not yet; the worker's cloud credentials matter too. With async tools in Claude Managed Agents (beta, header `managed-agents-2026-04-01`), the agent calls tools from scripts, and a script can act with any credential its calls can use. If those calls can use a self-hosted worker's AWS or Google Cloud credentials, the script can confirm its own call. Run tool calls somewhere they can't reach those credentials. Keep the cloud metadata server out of their reach as well, on AWS and on Google Cloud alike.